About five minutes is enough to get an agent of your own running in Anthropic's Agent SDK workshop repository, anthropics/agent-sdk-workshop. Start with a copy of the starter directory:

```bash
cp -r extend/_template 02-breakouts/my-agent
```

Next, open `02-breakouts/my-agent/config.py` to choose tools and write the prompt, and place some JSON in `02-breakouts/my-agent/data/`. Then launch it:

```bash
./workshop breakout my-agent
```

The workshop calls the result a breakout, and this sequence is its quick start for making a new one.